**Q: New to Claude Code. What does the Write tool do to a file that already exists, and why did it refuse to touch one of my old Japanese text files?**

Write works with whole files. It either creates a new file or overwrites an existing one with the full content Claude provides. For targeted changes to part of a file, Claude Code has a separate tool, Edit.

The refusal may come from the file's encoding. Write declines to overwrite some files that aren't UTF-8, and Shift-JIS text is one example. Check whether your file uses that encoding. Separately, with some models and files, Claude must read an existing file in the current conversation before Write can overwrite it.